`anthropic` names three different official Anthropic SDK packages for the Claude API, depending on the registry: the Python SDK on PyPI, the Ruby SDK on RubyGems, and the beta Rust SDK on crates.io. The remaining five SDKs have distinct names. TypeScript uses `@anthropic-ai/sdk` on npm, C# uses `Anthropic` on NuGet, and PHP uses `anthropic-ai/sdk` on Packagist. Go's package is `github.com/anthropics/anthropic-sdk-go/v2`, and Java's is `com.anthropic:anthropic-java`.